Did moving to Claude-written code pull Mercado Libre's managers and senior engineers further away from coding, leaving them only to review?

It went the other way, according to Anthropic's case study. The shift to Claude-written code reshaped Mercado Libre's development team, and 30% of managerial roles were contributing code again. The case study also quotes the company on its senior people: "Productivity gains with AI have put our most senior engineers back to building code, not just reviewing it."